**Recognizing a streamed call that was cut off**

Half of a flight search's arguments arrive over a Claude API stream, and then the input stops short and no further block follows. This is how a strict tool call (`strict: true` on the tool definition) looks when it ends unfinished. Such a partial call must not be sent back in the following request. It can be identified as a `tool_use` block that stayed open because no `content_block_stop` event arrived for it.